"Go beyond analysis: surface what's costing you revenue, take action across your stack, build workflows to automate work end-to-end." This sentence, addressed to ecommerce users, describes finding the causes of lost revenue, acting across the tools a store uses, and automating work from start to finish with workflows. It comes from the Claude marketplace listing for the Noibu plugin, which is built for ecommerce.